**Q: Filling in our internal table of Claude models. For the two 5.1 releases I need the exact ID, the purpose, and any retention note.**

Both launched on September 1, 2026:

| Model | ID | Launched as |
|---|---|---|
| Claude Fable 5.1 | `claude-fable-5-1` | Successor to Claude Fable 5 for long-running agentic coding, knowledge work, and research |
| Claude Mythos 5.1 | `claude-mythos-5-1` | A model for Project Glasswing participants |

The retention note was the same for each, and it matched Claude Fable 5. These models require 30-day data retention. Zero data retention is not available for either one unless Anthropic expressly authorizes it.